**An unused `input` parameter stays in the signature**

Having nothing to read from a tool call is no reason to drop the parameter from a desktop driver method. Four of Claude's computer tools arrive without fields, namely `screenshot`, `cursor_position`, `left_mouse_down` and `left_mouse_up`, and all four have input types anyway. A Python subclass of the beta `BetaAbstractComputerToolset20260801` class finds them in `anthropic.types.beta`, for instance `BetaComputerCursorPositionInput`.

```python
def cursor_position(
    self, context: BetaToolsetCallContext, input: BetaComputerCursorPositionInput
) -> BetaComputerCursorPositionResult:
    x, y = self.display.cursor()  # display is your own desktop wrapper
    return BetaComputerCursorPositionResult(x=x, y=y)
```